A comment appears on the release tracker that Jamal, an engineering lead, shares with his team: "The colors are hard to read, can we tone them down?" He agrees, but he is wary of reworking the look and accidentally altering task text or flipping a status.

The tracker is a shared artifact, a piece of work Claude built from a chat, and Claude can handle the edit. When someone leaves a comment, Jamal can ask Claude to make the update right from the comments. Claude can change the content, and it can also change things like styling while leaving the actual content and statuses untouched.

So he asks Claude to soften the colors as the comment suggests. If a later comment asks for different wording, he can request that too. Artifact creation and sharing depend on the Claude plan.